**I assumed archiving a Claude Managed Agents agent meant running an update with some flag switched on. Can't find that flag on `AgentUpdateParams` in Java. What am I missing?**

Archiving has its own method. Hand the agent's ID to `client.beta().agents().archive(...)`, with no params builder:

```java
var archived = client.beta().agents().archive(agent.id());
System.out.println("Archived at: " + archived.archivedAt().orElseThrow());
```

The object that comes back has an `archivedAt()` value giving the time of archiving. That value is optional in the Java SDK, which is why the example unwraps it with `orElseThrow()`. `AgentUpdateParams` is for changing the agent, for example its system prompt, through `client.beta().agents().update(...)`. Both methods are in the beta namespace and take the agent ID.